Someone who runs marketing in Omnisend and wants to build it, analyze it and improve it while working in Claude has a matching entry in the Claude marketplace. That entry is called Omnisend MCP. Its page is at claude.com/marketplace/plugins/omnisend-mcp, where an "Add to Claude" link appears beneath the name and the one-line description.